**Q: I'm new to managing Workspaces with the Claude API. When I call Update Workspace, which settings can I change, and is any field mandatory?**

None of the body parameters is required. Update Workspace (`POST /v1/organizations/workspaces/{workspace_id}`, in the beta organization API) takes seven optional ones:

- `name`: the Workspace's name.
- `display_color`: its hex color in the Anthropic Console.
- `tags`: user-defined string key-value pairs.
- `data_residency`: allowed and default inference geos.
- `external_key_id`: a customer-managed encryption key configuration.
- `inference_data_privacy`: storage of retained inference data and transcript copies, plus human review (requires the `anthropic-beta` value `efs-2026-10-01`).
- `user_profile_id`: a user profile to attach.

A rename can therefore be as small as this:

```json
{"name": "Research"}
```

Be careful with `external_key_id` and `user_profile_id`, because neither can be replaced or removed once set.